**Why a Claude Tag channel session can't reach a host**

If Claude, running a Slack channel task in an Anthropic-hosted Claude Tag environment, finds a host unreachable from its sandbox, check whether any setting permits that host. A request gets through when the host is in a credential's allowed websites, is an allowed domain, or is covered by the environment's network access level. With no match in any of these, the request is stopped by Agent Proxy, the checkpoint between the sandbox and outside hosts. Git operations and GitHub API calls use a different route, the GitHub proxy.